**Two-step response to the comment loading message**

"This attestation may have a comment that couldn't be loaded" on the Security posture page in claude.ai has an ordered response:

1. Reload the page and try again.
2. If the message is still there, contact your Anthropic account team.

Do not clear the attestation at either step. Clearing deletes any comment on it, the deletion cannot be undone, and the message might remain on every attestation afterward.